**Q: Just confirming before I wire up my Windows client: the Zoom Video SDK key and secret stay on my server, and the backend produces the token, correct?**

Correct. The Video SDK Windows preflight runbook in the partner-built Zoom plugin (anthropics/knowledge-work-plugins) lists three required items in its credentials check. First, the Video SDK app credentials, meaning the SDK Key/Secret, are stored server-side. Second, the session JWT token is generated by the backend. Third, the session fields `sessionName`, `userName` and role type are resolved before the client joins the session. Make sure that last item is covered too, since the runbook treats it as part of the same required-credentials step.